**I assumed the BillingMart plugin only dealt with customers and had nothing for suppliers or bills. Did I get that wrong?**

You did, since the tool list covers both. BillingMart's MCP server, listed in the Claude marketplace, has client tools that include `create_client`, `add_client_contact`, `archive_client` and `client_statement`. For vendors and bills, the list includes `archive_vendor`, `create_bill` and `attach_bill_document`. The listing also names access to accounts payable reports among the server's key features. Every one of these tools operates within the existing access rights of the user who connected Claude to the BillingMart workspace.